**Q: Keycloak is our identity server. Can it take workload authorization grants from self-hosted Claude Managed Agents, and do I follow the usual trust steps?**

It can, by a different route. Keycloak, an open-source authorization server, doesn't have the `typ`, `agent_id`, or `resource` checks. Normally a server that can't make a check must not accept grants, and Keycloak is the single exception. Follow the guide "Set up Keycloak for workload authorization grants", which makes up for those three gaps and replaces general trust steps 1 to 6, from fetching keys through registering a client. The last step still applies: give the operator your exact issuer URL, token endpoint, scope names, and any client ID, and say whether a service on those ports or the MCP server's trusts the deployment's network.